**Typing x doesn't press the `x` button in a Claude Code mod's pane**

In a notes pane drawn by a Claude Code mod, each row can start with an `x` that deletes the note, yet hitting the x key won't activate it. The way to reach it from the keyboard is Tab, repeated until that button is focused, followed by Enter. The letter comes from the `Button`'s `label: 'x'`, which is display text and not a hotkey. Don't confuse it with the `✕` in the top border, which Claude Code itself draws for closing the pane.

```text
╭──────────────✕─╮
│ x buy milk     │
│ x call bob     │
╰────────────────╯
```